**Case Study: A Client Call Before a Flight**

Anthropic gave small business owners and entrepreneurs early access to Claude Duet, its proactive agent app designed around Claude Opus 5.5. The company's article introducing the app reported the experience of one tester, Mya.

**What happened.** Mya had a call coming up with a potential client. Claude Duet saw the call on her calendar and prepared a brief. It also noticed that the call fell right before her flight, and it offered to move it. "I didn't realize that it was right before my flight," she said. "I love that proactivity."

**Who started the exchange.** The episode fits the way Anthropic describes the working relationship: Claude Duet comes to the user first. Users message it by voice or by typing in a single ongoing thread, which is the starting place for a quick reply and a weeklong project alike.

**What it did and what it offered.** Claude Duet prepared the brief, whereas it only offered to reschedule. By design, the app reads, drafts, and prepares work on its own and checks with the user before important actions like sending an email or making a purchase. It won't always ask first, however, and running a task the user has scheduled is one such case.

**Limits of the example.** This is one tester's account. Anthropic warns that Claude Duet still might misread a thread or miscalibrate what's urgent. Because its core functionality was built around work, personal errands such as booking tickets aren't quite as strong. Users can watch its browser as it works and take over whenever they choose.